**App-behavior keys in a Claude Desktop MDM profile**

App-behavior keys in Claude Desktop include `disableConnectorSignInInApp` and `disableAutoUpdates`. If a mobile device management (MDM) profile holds only keys of this kind, such as `disableConnectorSignInInApp`, Claude Desktop ignores a value that a user or a bootstrap server supplies for another one, such as `disableAutoUpdates`. Team and Enterprise administrators should therefore put all the keys they use in the profile.